Profile scoping in a device management system is one of two ways to give a group of Claude for Government users a different Claude Desktop connection. The administrator assigns a different configuration profile (the managed keys that include `bootstrapUrl`) to that group's devices. The alternative is to leave those devices without any profile and use the single-machine path, in which an administrator installs the app on each device and enters the bootstrap address in the app's built-in configuration window. Removing the profile from a device returns it to local control.